bunq's in-house LLM router is a system that manages different models, providers and configurations for the European neobank. Thanks to it, adding Claude took just days, according to Anthropic's bunq customer story. "Our internal benchmarks and LLM router made it easy to test and integrate quickly," bunq's team noted. The team also said the Anthropic team was always on hand to support it, from optimizing prompts to scaling up capacity.